An online bike shop's sales chat lets a small in-house, non-Claude model answer shipping questions while Claude Fable 5.1 handles fitting advice. The developer, worried that foreign replies will spoil Claude's earlier reasoning, has been keeping two separate transcripts.

One transcript works. Preserved thinking on the Claude API checks that the conversation before each replayed `thinking` block is unchanged, and an appended turn changes nothing earlier. Turns from a non-Claude model leave earlier thinking valid on these conditions:

- They are appended after the existing history.
- They are ordinary assistant messages with `text` and `tool_use` content and no `thinking` blocks.
- Nothing earlier in the history changes.

```json
{"role": "assistant", "content": [{"type": "text", "text": "Orders ship in two days."}]}
```

Thinking that Claude Fable 5.1 produces after such a turn stays valid as well.